**Nobody has to open a conversation per chapter**

For a textbook publisher's answer-key checker, a developer was about to write code that opens forty separate conversations, one per chapter, each with a hand-written prompt.

A workflow run in Claude Managed Agents (beta, header `managed-agents-2026-04-01`) makes that code unnecessary. The agent writes a workflow, a program that runs many agents and combines what they return. Each agent in the run works in its own session thread, and the server creates those threads as the workflow needs them. The prompt that each agent works on is written by the workflow program. The developer neither creates threads in advance nor drafts forty prompts. She turns on `workflows` in the agent's `multiagent` block and describes the checking task.